Text left in a web form becomes visible to Claude as soon as a person returns the browser to it, and any account that person logged in to becomes usable by the agent. This happens because Claude resumes with tools, screenshots among them, that show where things are and what to click next. During the person's own turn, Claude neither views the page nor captures screenshots. These are the terms of taking control of the cloud browser in Anthropic's Claude Duet.